**New to this. How do I test Rust code that calls Claude? Do I need to build a fake server?**

A mock client comes with the Anthropic Rust SDK (in beta), behind the `test-util` Cargo feature. Run `cargo add anthropic --features test-util` to turn it on. You queue responses on the mock, make calls through it, and then inspect the requests it recorded. This example uses the Tokio runtime:

```rust
use anthropic::{
    transport::mock::MockHttpClient,
    types::messages::{Message, MessageCreateParams, MessageParam, Model},
};

#[tokio::main]
async fn main() -> anthropic::Result<()> {
    let api = MockHttpClient::new();
    api.push_message(Message::mock("Hi!"));

    let params = MessageCreateParams::builder()
        .model(Model::ClaudeOpus5_6)
        .max_tokens(1024)
        .messages([MessageParam::user("Hello, Claude")])
        .build();
    let message = api.client().messages().create(params).await?;

    assert_eq!(message.text(), "Hi!");
    assert_eq!(api.last_request().json()["max_tokens"], 1024);
    Ok(())
}
```

Here `push_message()` queues the reply, and `last_request()` returns what your code sent.